**Annotated exchange: the Claude Enterprise sign-out request over plain HTTP**

Some installed versions of the SDK or the `ant` CLI don't include the Admin API's beta sign-out endpoint. The request can then be sent directly over HTTP. The lines below show the parts specific to this endpoint; the request also carries the `anthropic-version` header and an Enterprise Admin API key with the `write:members` scope.

```http
POST https://api.anthropic.com/v1/organizations/users/user_01AbCdEfGhIjKlMnOpQrSt/sign_out
anthropic-beta: admin-user-sign-out-2026-10-08
```

**Path.** The member's `id`, as returned by the member list, is the only input.

**Beta header.** It is mandatory on every request. Leaving it off yields a 400, and the error message states the value to send.

**Body.** There is none.

On success the status is 200 and the payload is the member:

```json
{
  "type": "user",
  "id": "user_01AbCdEfGhIjKlMnOpQrSt",
  "email": "jane@example.com",
  "name": "Jane Smith",
  "role": "user",
  "added_at": "2026-06-12T09:14:03Z"
}
```

**Reading the response.** The role and the other fields are the same as before the call, because Jane remains in the organization. What changed is that she is signed out of Claude on every browser and device. The effect spans her whole Claude account, including any sessions in other organizations or on an individual plan. Use the call when a device is lost or stolen, during a security incident, or while an account is examined before a decision on removal.

With a version that has the endpoint, the SDK and the CLI add the beta header automatically. The Python SDK equivalent is:

```python
import anthropic

client = anthropic.Anthropic()

user = client.beta.organization.users.sign_out("user_01AbCdEfGhIjKlMnOpQrSt")
print(f"id: {user.id}")
```